**Our Claude wrapper on Amazon Bedrock is built around Converse. If I want long answers to pick up where they stopped, do I have to give up streaming or rewrite anything?**

You keep streaming, but the call has to change. Resumable Messages, the beta feature that continues a stopped Claude turn with a resumption token, works on Amazon Bedrock (`bedrock-runtime`) only through the InvokeModel API. The Converse API doesn't support it. InvokeModel works for this feature whether you stream the response or not, so port the wrapper's calls to InvokeModel and send the beta header `resumption-2026-10-08`. Check where you deploy before starting: Resumable Messages is in beta on Amazon Bedrock and isn't available in AWS GovCloud.